**Question one: instructions in their own words**

The first question in classifying a Claude Platform offering as promptable or non-promptable asks whether end customers (your own customers) can tell Claude what to do in their own words. The answer is yes, and instructions are open-ended, if they can type their own requests. Adding a system prompt in your product doesn't change that answer. The answer is no, and instructions are limited, if they click a button, pick an option, or supply content while only you write the instructions. A "no" counts only when your product enforces it.